# Worked example: session IDs across one day of Claude for M365

Priya uses Claude for M365, the Claude add-ins for Office apps, on one laptop with a Claude account sign-in. Each request for a model response names the add-in and carries a random device identifier, a session ID, and her account ID. In a third-party platform deployment, the same requests would have neither an account ID nor an email address.

**Word.** She asks Claude to revise a contract clause. Her chat message uses the conversation's ID as its session ID. The add-in also sends helper requests, which are extra calls to the same model endpoint. One checks Claude's reasoning before it edits legal language, and another checks how the document looks after the edit.

**PowerPoint.** Claude edits a slide, and a helper checks the slide's appearance afterward.

**Outlook.** She selects a passage in a draft, and a helper rewrites it. Helpers here also learn writing style from recent sent mail, each time she agrees to it, and learn draft preferences from her edits while that learning is on.

**All three apps.** Helpers write the status line shown while Claude thinks and summarize a conversation that grows long. With memory on, they check each entry before Claude saves it.

Now count the session IDs. Each conversation contributes its own ID. Helper requests follow another rule, because their ID combines the kind of helper, the device identifier, and the UTC date. If Priya has five passages rewritten in Outlook on one UTC date, those five requests share one session ID. A summary request that day has a different kind, and a rewrite on the next UTC date has a different date, so each is built from different inputs.